When an invention disclosure arrives, someone has to decide whether it merits a prior-art search and review by patent counsel, whether it needs further investigation, or whether it should be declined. Anthropic's GitHub repository anthropics/claude-for-legal supplies a first-pass screen for that triage. It is the `invention-intake` skill of the ip-legal (IP Counsel) plugin, and its command is `/ip-legal:invention-intake`.